Who picks the cache boundaries in an advisor model's transcript? The server does. For the advisor tool, a Claude Messages API beta in which an executor model requests guidance mid-generation, the developer only enables or disables advisor caching and selects a `ttl` of `"5m"` or `"1h"`. That contrasts with `cache_control` on content blocks, where you position a breakpoint yourself. The switch is the tool definition's `caching` object, which stays off while it is `null`.